A publishing house has Claude running in several clouds and a reading-companion app in the hands of the public. Its developer must describe all this when applying from an editing-tool vendor's link for zero data retention or Enterprise Frontier Safeguards (in beta) in the Verification Portal, Anthropic's site for applying to programs. Cloud admins can supply the IDs of the company's other Claude organizations, AWS accounts, Google Cloud projects, and Azure subscriptions that use Claude. For Google Cloud, the form wants project numbers. The product team answers the rest: whether people outside the company use a product that it built on Claude, and whether those people can prompt the model. The application also takes a link to the product, here the reading app, with a short description.